An administrator at a marketing agency is tidying up roles and wants to know whether a role reaches a Claude connector through a blanket grant or through one made for that connector. The `granted_via` field in List Connector RBAC Roles (`GET /v1/organizations/connectors/{connector_id}/rbac_roles`) answers this. It is `connector` when the role has a tool-access grant on this connector or on one of its tools, and `all_connectors` when only the role's grant on all connectors provides access. It is null whenever `permission` is `blocked` or `unknown`. The field shows where a grant exists; it does not say which grant set the `permission` level. The endpoint is in the beta Connectors API (header `anthropic-beta: ce-connectors-2026-09-16`) for Claude Enterprise organizations only, excluding Claude Console organizations and those with HIPAA readiness enabled.